The scientists at Oren's company are happy that Claude can reach their research databases, but as the IT administrator he keeps hearing about what it is missing. Meeting notes sit in Google Drive, decisions get made in Slack, and the sample inventory runs on a system the company built itself.

The first two are covered by connectors that Claude already includes. Alongside the Claude for Life Sciences connectors for research and clinical platforms, Claude has connectors to workplace and productivity platforms such as Microsoft 365, Gmail, Google Drive, Box, Databricks and Slack, plus many more.

The homegrown inventory system needs a different route. Oren can add a custom connector, which connects Claude directly to the tools and data sources that matter most to a team's workflows, including one such as this that has no ready-made connector.